**The list call for organization webhooks takes `limit` up to 100, so I can have at least 100 endpoints, right?**

That number is a page size. The maximum is 32 organization webhook endpoints per organization in this beta feature of the Claude API, and a request that would give you more than 32 fails with a `400`. The `limit` parameter only controls how many endpoints one list response holds: 20 by default, 100 at most.

At the ceiling, free a slot with `DELETE /v1/organizations/webhooks/{webhook_endpoint_id}`. You can also consolidate, because one endpoint's `enabled_events` can name several event types. An update replaces the whole list, so include the types that you want to keep.